**Q: How do I show components and the connections between them in an html-plan page, and how big can that get?**

Use `doc-flow`, one of the fallback blocks in the html-plan plugin (anthropics/claude-plugins-community), meant for when no main block fits. It shows parts and how they connect, with at most 12 nodes in 2–3 columns. The text source defines nodes, places them in grid rows, and adds labelled arrows:

```html
<doc-flow caption="Two stores feed one function.">
<script type="text/plain">
api  = API / routes.ts
db   = scheduled_messages [db]
+ wk = Worker / worker.ts [green]
| api | db |
| . | wk |
api -> db : insert
wk -> db : claim
</script>
</doc-flow>
```

A line like `db = scheduled_messages [db]` defines a node, `| api | db |` is a layout row, and `api -> db : insert` is an arrow labelled "insert".